Update Bundle, a request in the beta Claude Tag API (Claude Enterprise organizations only), sets a Bundle's instructions from the `instructions` field, spelled `Instructions` in C# and Go. Text replaces the stored instructions and isn't trimmed. An empty string or `null` clears them, and omitting the field changes nothing. Prefer the empty string for clearing, because some clients drop a `null` field from the request. This JSON body clears the instructions:

```json
{"instructions": ""}
```